The Claude Desktop `.msix` package registers a Windows service during installation, and Cowork, the agentic workspace in Claude Desktop, uses that service. For this reason an install run by a standard user fails. Anyone who installs the package by hand on a device for Claude for Government needs to be a local administrator, while fleet deployments can have a management system provision it from the system account.